**Q: I just installed the regulatory-legal plugin from Claude for Legal. Where do I start?**

A: Run `/regulatory-legal:cold-start-interview` first. In Anthropic's Claude for Legal repository (anthropics/claude-for-legal), each practice-area plugin is built around a cold-start interview that learns your playbook, and the regulatory-legal version covers three things: your watchlist, your policy index and materiality. The repository's practice-area plugins also keep a `CLAUDE.md` practice profile that every skill reads from.

For organizing your work, the same plugin has `/regulatory-legal:matter-workspace`, which manages matter workspaces at the practice level.

```
/regulatory-legal:cold-start-interview
/regulatory-legal:matter-workspace
```